**Q: Pre-launch checklist review for Claude Platform on AWS. We negotiated private pricing for Amazon Bedrock last year. Anything to add, or does that sort itself out?**

Add one item and put it ahead of any usage: contact your Anthropic or AWS account representative. Customers with an existing Amazon Bedrock private offer should do this before getting started with Claude Platform on AWS, to ensure their discounts are applied correctly.

The order matters because a late fix can't recover the difference. Discounts can't be applied retroactively to usage incurred before your private offer is accepted, and that includes early test traffic. Talk to the representative first, accept the private offer in AWS Marketplace, and then begin sending requests to Claude Platform on AWS.